**Created time**, on a stack's **Stack info** tab in the AWS CloudFormation console, guides the repair when you changed `RoleDigest` while deploying an Amazon S3 bucket for Enterprise Frontier Safeguards (beta) and **Test setup** reports "Anthropic could not assume the verify role". Read it on the stack whose deploy succeeded, along with `BucketName` on the **Outputs** tab. If the time matches your first deploy for this bucket, delete the stack. Its bucket and KMS key remain, so delete that unused bucket, plus any failed stack named in the **Connect storage** dialog's command. Then run that command with the dialog's file.